**Q: Users of my Claude-based assistant can toggle a "think harder" mode and switch rules during a chat. Can I support that without losing the prompt cache?**

Yes, if your model supports the message-based forms. On the Claude API, a mid-conversation change keeps the prompt cache when you send it in a message instead of altering the top of the request.

For new rules, add a mid-conversation system message and leave the original system prompt unedited. For the "think harder" toggle, use per-message effort, which is in beta, in place of changing the top-level `effort` setting.

Model support varies, and it varies separately for each form, so check both against the model you run before building the toggles on them.